**Just confirming before I edit my build: the Zoom plugin's Qt demo links the native SDK from the project's own `lib` folder, alongside Qt and ALSA?**

Yes. In the Linux Qt example from the Zoom plugin in anthropics/knowledge-work-plugins, the `VideoSDKQtDemo` executable is linked against four things: the `Qt6::Core` and `Qt6::Widgets` targets, the ALSA audio libraries through `${ALSA_LIBRARIES}`, and the native Zoom SDK library `libvideosdk.so`, referenced by its path under the CMake source directory:

```cmake
add_executable(VideoSDKQtDemo ${SOURCES})

target_link_libraries(VideoSDKQtDemo
    Qt6::Core Qt6::Widgets
    ${ALSA_LIBRARIES}
    ${CMAKE_SOURCE_DIR}/lib/libvideosdk.so
)
```

The path `${CMAKE_SOURCE_DIR}/lib/libvideosdk.so` corresponds to the `lib/` directory that the project layout sets aside for SDK libraries.